Seeing a log position such as 41 on an `anthropic_access` event is only a starting point for verification in the beta Access Transparency transparency log. The position says where the event's entry, called a leaf, should be found. Whether the event is really committed there stays open until you verify inclusion. The log hands out this position at append time, and the leaf's own fields do not contain it. On Compliance API Activity Feed events, this pointer is the `transparency_log_leaf_index` field.